**How many model IDs change in a request that has an advisor?**

*Reviewing a pull request. The whole diff is this line of Python, and the request also uses the advisor tool. Approve?*

```python
model = "claude-fable-5-2"  # was "claude-opus-5"
```

Not yet. That line changes the executor, the model that runs the request, but the advisor tool (in beta) carries its own `model` value. Once the executor is `claude-fable-5-2`, the advisor's `model` must be `claude-fable-5-2` or `claude-mythos-5-2`. Any other advisor, such as a leftover Claude Opus 5 or Claude Fable 5.1, produces a 400 error. Ask the author to update both IDs in the same change. `claude-mythos-5-2` is an option only for organizations verified through Anthropic's verification programs.